Clearing, for a turn-scoped system message in the Claude Messages API, begins on the request in which a later `user` message first appears and continues on all requests after it. A turn-scoped message is a `role: "system"` message with `clear_at: "next_user_message"`, available in beta under the header `mid-conversation-system-clear-at-2026-08-21`. Once cleared, it renders nothing to the model and adds no input tokens. It is not removed, though. The message stays in the `messages` array as part of the history and should be resent verbatim.